Before writing a React component for a sprint panel, Mei wants to know which data types she can import in the Canopy app and which do not exist.

The Canopy build plan (`prompts/canopy/BUILD_PLAN.md` in the archived repository anthropics/riv2025-long-horizon-coding-agent-demo, a spec for a JIRA-like app) lists them in `shared/src/types.ts`, each inferred from a Zod schema. They come in seven groups:

- Common: `IssueType`, `Priority`, `SprintStatus`, `StatusCategory`, `Pagination`, `ErrorResponse`
- Project: `CreateProject`, `UpdateProject`, `Project`
- Issue: `CreateIssue`, `UpdateIssue`, `Issue`, `BulkUpdateIssues`
- Sprint: `CreateSprint`, `UpdateSprint`, `Sprint`
- Board: `BoardColumn`, `Board`, `UpdateBoard`
- Comment: `CreateComment`, `Comment`
- Search: `SearchQuery`, `SearchResult`

For her panel, Mei imports `Sprint` and, for edits, `UpdateSprint` from `@canopy/shared`. The plan forbids redefining these types locally.